**Q: First trip to Portugal and I'm nervous about tipping wrong or being rude at dinner. Can Claude brief me properly, beyond what one blogger thinks?**

Use Research, the Claude feature that searches across multiple sources and gives you a complete report. It suits learning a destination's customs, etiquette and practical details before you arrive. A prompt for Lisbon could be: "Research practical local knowledge for Lisbon. What should I know about tipping culture, restaurant etiquette, how transit actually works, common tourist mistakes to avoid, and any customs I should respect? I want the full picture from multiple sources, not just one travel blog's take."